**How to Set Risk Levels and Lighten Review**

These steps follow the guidance in Anthropic's article "The path to an AI-native SDLC: where and how to start" (December 17, 2026), where SDLC means software development lifecycle.

**1. Sort recent changes.** Ask a senior engineer and your control owner to place recent changes, with rationale, into three lists: exploration, routine and critical. Ideally the decisions rest on a review of industry regulations, the scope of impact, and data on past incidents, issues, reverts and fix-forwards.

**2. State the goal.** The authors say moving more changes toward fewer human approvals should be the stated goal, because otherwise the bottlenecks remain. They call it a misconception that this means the enterprise takes on more risk. Reviewers focus on the riskiest changes, and review lightens on lower-risk changes as your data supports it.

**3. Strengthen safeguards first.** Put guardrails in place to monitor changes, and use AI, for example code review, to reduce the burden on reviewers. Do both before you reduce approvals.

**4. Identify risky changes.** The Claude Code team used a classifier that identified risky changes based on the team's description of the product and risks, as described in "Our PRs doubled every 45 days. Here's how code review kept up". Claude Approvals, in beta when the December article appeared, can be used for this job. It is the approving component of Claude Ship: Code Review finds issues on a pull request (PR), PR Steward (beta) pushes fixes, and Claude Approvals approves under team policy until the PR is ready to merge.

**5. Consider design changes.** The Claude Code team also made design choices, such as starting to reduce the Claude Code CLI's startup path to isolate risk in smaller components.